**Inventory of a sandbox at minute 59**

An agent in self-hosted Claude Managed Agents on Docker Compose is building a documentation site, and its turn is nearly an hour old. The sandbox that runs its commands is about to stop, because on Docker Compose and Kubernetes a sandbox ends after about 1 hour regardless of any setting or any turn in progress. The table lists what the agent has at that moment and what the new sandbox will have.

| Item | After the switch |
| --- | --- |
| Edited pages in `/workspace/docs` | Present |
| Half-written `/workspace/site/index.html` from the build that gets interrupted | Present, as the tool call left it |
| Downloaded theme archive in `/tmp` | Gone |
| Preview server started in the background | Not running |
| A change to a memory store that was not yet saved | Gone |

The second row is easy to misread. `/workspace` keeps whatever the interrupted tool call left there, so a file's existence does not show that the step which wrote it finished. The third and fourth rows mean that the agent has to download the theme again and start the preview server again if it still needs them.

The handover takes a short while. On this Docker Compose stack the new sandbox usually starts within about 2 minutes, and the same job on Kubernetes would usually resume within about 6. The turn then goes on. The client application receives no event about the change of sandbox.